**Claude Code 2.0.67: thinking mode and permission search**

Claude Code 2.0.67 enabled thinking mode by default for Opus 4.5 and moved thinking mode configuration to the `/config` command. It also added search functionality to the `/permissions` command. There, the `/` keyboard shortcut filters the permission rules by tool name.